Parties, property, term and rent, responsibilities, consent and notices, and special provisions are key points that a reader might want from a sublease agreement. A developer summarizing such agreements with Claude can record those six topics in Python as a plain list of strings:

```python
details_to_extract = [
    "Parties involved (sublessor, sublessee, and original lessor)",
    "Property details (address, description, and permitted use)",
    "Term and rent (start date, end date, monthly rent, and security deposit)",
    "Responsibilities (utilities, maintenance, and repairs)",
    "Consent and notices (landlord's consent, and notice requirements)",
    "Special provisions (furniture, parking, and subletting restrictions)",
]
```

This sample list goes by the name `details_to_extract`.